**Troubleshooting: an MCP tool is missing in Claude Code**

*Symptom:* An MCP (Model Context Protocol) server is set up in Claude Code, but Claude isn't getting all of its tools. Three messages cover this situation, and each has a different cause. They apply in the CLI, the Desktop app and cloud sessions, because all three wrap the same Claude Code CLI.

**1. The input schema is unacceptable.** Open `/mcp` and look beside the server for `N tools left out`. The same condition can appear as `Claude wasn't given N tools because the Anthropic API would reject their input schemas`. Claude Code withheld those tools because the Anthropic API would refuse their input schemas.

**2. The tool's name is too long.** The message reads:

```
Tool "mcp__<server>__<tool>" is not sent to Claude: its name has <N> characters and the API accepts at most 128
```

The 128-character ceiling applies to the full name in the form `mcp__<server>__<tool>`, so the server name counts along with the tool name. Claude Code doesn't send a tool whose full name is longer than that.

**3. The MCP tools are over the API's limit.** `MCP tools exceed the API's limit` names no single tool. When it appears, the Claude Code feature to configure is tool search.

In short, a count beside a server in `/mcp` points to schemas, a character count points to one tool's name, and the limit message points to tool search.